**Q: Before a launch we always lose track of which reps asked for the feature months ago. Can Claude Tag help round those up?**

Steph Soderborg of Anthropic's product strategy and operations team used it for that job, according to Anthropic's August 28, 2026 article. With Claude Tag, which brings Claude into chat tools like Slack, she consolidated the asks for an upcoming feature so she could directly notify each sales rep who had requested it on a customer's behalf. The consolidated list came back in about 26 minutes and covered roughly 24 accounts. It had one line per requester, giving the person's Slack handle, team, account, and a link to the original ask.